Reviewing a pull request late on a Friday, Amara notices that her colleague's iPhone code starts working with the support chat channel first and only sets up the surrounding context a few lines later. She suspects the order is wrong and wants a rule to cite.

The `contact-center/ios` skill in the partner-built Zoom plugin for Claude has a list headed "Hard Guardrails" for the Zoom Contact Center SDK for iOS. Two entries apply here. The first reads: "Set `ZoomCCContext` before channel operations." Another reads: "Use item-based initialization for channels."

`ZoomCCContext` is the SDK's context type, and items are represented by `ZoomCCItem`. Amara can ask for the context to be set before any channel operation runs, and she can check that each channel uses item-based initialization.